Between the first click on an app's page and the final submission, publishing a Linked billing app in the Claude Platform OAuth beta can ask for three things. It may want evidence that you control the domain: you create the TXT record it provides in your DNS, click **Check**, wait for **Proven**, then click **Continue**. It may ask whether connectors should go in with the review, under **Include your connectors**. It may show a checkbox for the "Linked Billing Terms", its label for the Linked Billing Beta Terms. Handle whichever appear in the Claude Console dialog box, then click **Submit for review**.